**Can one token file serve both purposes?**

Reusing a single JWT file everywhere looks convenient when building on Linked billing, the beta that bills Claude API requests to a customer's organization. It usually doesn't fit, because the token sent to `auth.claude.com` and the token that SDK and CLI code uses for the operator service account typically need different audiences. Store them separately. The first is the client assertion, located through `CLIENT_ASSERTION_FILE`, and the second is the federation JWT, located through `ANTHROPIC_IDENTITY_TOKEN_FILE`.